A deployment bot runs tests on branches from outside contributors, hands the logs to Claude, and can then push a release. The developer built it from Anthropic's async tool loop tutorial for the Claude Messages API, in which slow tools run in the background and report later.

The tutorial's slow tool is a stand-in that sleeps for 10 seconds and returns a fixed summary. Real output differs: a test log can carry text from outside the developer's control, such as lines printed by a contributor's code. Treat that output as untrusted, following the Claude Platform guidance titled "Treat tool output as untrusted."

The release tool raises a second concern. A deploy is a risky step, as is a payment, and any tool that takes such a step should follow the guidance titled "Handle async tool output safely." This bot needs both when the stand-ins are replaced.